Learners in a Spanish practice app chat with Claude, which has a dictionary tool. The side panel can show only one definition per turn, so the developer wants a ceiling on lookups. Most turns are ordinary conversation, though, and a learner who types "¡Hola!" should get a greeting back with no dictionary entry.

In the Claude API, the `tool_choice` type `auto` fits this case. It is the default type. Adding `disable_parallel_tool_use: true` inside the `tool_choice` object limits Claude to at most one tool call in each response, and it does not force a call. Claude remains free to reply in plain text and use no tool.

```python
tool_choice={"type": "auto", "disable_parallel_tool_use": True}
```

That Python argument goes to `client.messages.create`. The app's code should handle both outcomes: a response with a single `tool_use` block, which fills the panel, and a text-only response, which leaves it empty.